A nonprofit's grant-proposal agent will write drafts that run many pages. Its developer is about to route model calls through the organization's own relay, which by habit waits for a complete response before passing anything along.

That habit is a risk for a self-hosted Claude Managed Agents server. A model gateway, meaning a relay that you run between the server and the model, has to pass on streamed replies as they arrive. If it holds them back, long replies can fail, and proposal drafts are long replies.

Order matters here. The developer first has the gateway reconfigured to forward streamed output without waiting, and only then restarts the servers to pick up the new inference settings. Streaming is one of three gateway behaviors to configure before that restart. The other two are forwarding the thinking-related header and field, and limiting added `cache_control` breakpoints.